On the project board for a wine distributor's internal sales-forecast helper, a single card reads "sign agreement, get access." The engineer who owns the card wants to know whether it covers everything.

It needs a second card. On Claude Models on Google Cloud (Anthropic managed), an organization gets access to the Enterprise Frontier Safeguards (EFS) beta only when two things are true. The terms have been accepted, and Anthropic holds a record that the organization doesn't process protected health information (PHI). One without the other leaves access closed.

The second card has a consequence worth writing on it: once that record exists, HIPAA readiness is ruled out for the organization. A company with both a Business Associate Agreement (BAA) and Legacy Zero Data Retention (ZDR) should skip the confirmation and use EFS in a new organization.